# Troubleshooting: a Claude Security finding shows no Resolution

**Applies to:** Claude Security, the capability in Claude that continuously watches codebases for vulnerabilities, tracks each finding until it is fixed, and suggests targeted patches for human review. It is a beta feature for users on Enterprise plans.

**Symptom:** A finding has a Title, Severity, Category, and Location, but there is no Resolution field and no Triage note.

**Cause:** Those two fields appear only on resolved findings. Check the Status field, which reads either Open or Resolved and includes the date the issue was found. An Open finding has no Resolution to display.

**What to check:**

- **Assignee** names the person the finding is assigned to, if there is one.
- **History** lists every change made to the finding, with the newest entry first.
- **Location** gives the file path and line range, linked to the source. A single finding can cite several files and repositories.

**How to move it forward:** Go from the finding into a Claude Code session to generate a targeted fix. Claude Security compares open findings with the code that changed and marks a finding fixed when the fix lands.

**What appears after resolution:** The Resolution field takes one of these values:

- Marked fixed
- Fixed by a merged pull request
- Dismissed, as a false positive, an accepted risk, a duplicate, or for another reason

**Related symptom:** A resolved finding has a Resolution but no Triage note. That is normal, because the Triage note is optional.